**Q: Prereqs for the Vercel self-hosted sandbox quickstart?**

The Vercel variant in Anthropic's claude-quickstarts repository, which runs managed-agent sessions in Vercel Sandboxes, needs these installed:

- Node 20 or newer
- the Vercel CLI
- the `ant` CLI, version 2.0 or later
- `jq`, which the setup and test steps use to pull IDs out of `claude-lock.json`

You also need Anthropic credentials in your shell. Either run `ant auth login` once or export `ANTHROPIC_API_KEY`; one of the two is enough.

```sh
npm i -g vercel
ant auth login
```